`bash_20250124` is the current version of the bash tool on the Claude API, the client tool through which Claude requests shell commands that your application runs. Requests that declare it need no beta header. Claude Sonnet 3.7 (now retired) and every model after it accept this version, which covers all current Claude models. It is the version to choose for any new integration. In the Python SDK, the definition looks like this:

```python
tools=[{"type": "bash_20250124", "name": "bash"}]
```